**Q: Fetching and deleting Zoom cloud recordings through the API: which calls?**

The Cloud Recording tag of the Zoom Meetings API has four basic calls for this, according to the Zoom plugin's Meetings reference in anthropics/knowledge-work-plugins:

```
GET    /meetings/{meetingId}/recordings
GET    /users/{userId}/recordings
DELETE /meetings/{meetingId}/recordings
DELETE /meetings/{meetingId}/recordings/{recordingId}
```

The first gets a meeting's recordings (`recordingGet`). The second, which takes a `userId`, lists all recordings (`recordingsList`). The first DELETE removes meeting or webinar recordings (`recordingDelete`). The second DELETE adds a `recordingId` to the path and deletes a single recording file for a meeting or webinar (`recordingDeleteOne`). To remove just one file, use the path that includes `recordingId`.